Under 1.8MB is the size limit for the folder that holds a custom GIF pet for Anthropic's Claude desk pet. Inside it go GIFs 96px wide and a `manifest.json`. That file gives a `name`; a `colors` object with hex values for `body`, `bg`, `text`, `textDim` and `ink`, such as `"body": "#6B8E23"`; and a `states` object assigning GIF files to `sleep`, `idle`, `busy`, `attention`, `celebrate`, `dizzy` and `heart`, such as `"sleep": "sleep.gif"`. The claude-desktop-buddy repository calls this folder a character pack, and `characters/bufo/` shows one that works.